`interrupted` is the `CLAUDE_RUNNER_EXIT_REASON` value that a Claude Code self-hosted runner (public beta, Team and Enterprise plans) gives the `post-session` hook when a session was stopped or taken off the runner. Examples include a release to free the slot, a startup timeout, a server move, an archive or delete the runner's poll noticed before the process exited, a draining runner, and outlasting `--kill-session-after-min`. The session lifecycle counters differ: they count a release, a startup timeout, a server move, and an archive or delete the poll noticed first as `completed`.